A source of truth, in Claude Academy's AI-native SDLC playbook, is the one system named as authoritative for a given artifact, while the other systems hold a copy or a link. The choice can differ per artifact. The rule exists because work items in Jira, requirements tools, designs in Figma and change boards are hard to displace: auditors and regulators already accept them and other teams depend on them.